# How to Set Up the NPI Registry Integration in Claude and Claude Code

The NPI Registry integration lets Claude validate, look up and search United States healthcare providers by their National Provider Identifier (NPI). It draws on the CMS National Plan and Provider Enumeration System (NPPES) and relies on Claude's ability to use remote connectors. There are three setup paths, depending on your role and on where you use Claude.

**If you are an organization owner on a Team or Enterprise plan**

1. Open Admin settings > Connectors.
2. Click "Browse connectors".
3. Click "NPI Registry".
4. Click "Add to your team".

**If you are an individual Claude user**

1. Open Settings > Connectors.
2. Find "NPI Registry".
3. Click "Connect".

**If you work in Claude Code**

Claude Code installs the integration as a plugin. Add the marketplace first, then install the plugin from it:

```
/plugin marketplace add anthropics/healthcare
/plugin install npi-registry@healthcare
```

Restart Claude Code after the install, then confirm that the server is connected:

```
/mcp
```

Once the integration is connected, try a prompt such as "Check if NPI 1234567893 is valid and what type of provider it belongs to". Any license numbers and states in a returned record are what the provider reported, so ask the state licensing board whether a license is active.